Evidence that a skill may be hurting shows up as a benchmark expectation that fails in every with_skill run yet passes in the without_skill configuration. The mirror case, consistent passes with the skill and failures without it, is read more firmly, as a place where the skill clearly adds value. Both interpretations are part of the per-assertion analysis that `agents/analyzer.md` sets out for the analyzer agent in the skill-creator plugin of anthropics/claude-plugins-official.